**Q: Checking an assumption before I try the 3D Print Designer plugin for Claude. I expect it hands over a finished STL and nothing editable, so any later tweak means starting over. Correct?**

No, you get the design's code as well. With 3D Print Designer, Claude writes the part's design as OpenSCAD code and gives you that code so you can change it later. The workflow also has a checking step, in which Claude checks a picture and the measurements. You end up with two things: an STL or 3MF file for the printer, and the OpenSCAD code behind it. If a spacer needs a different dimension afterwards, you have the code to edit.